**`effort` and `autoCompactWindow` for agent team teammates**

`effort` and `autoCompactWindow` are subagent definition fields that Claude Code applies to an in-process agent team teammate, meaning one viewed through the agent panel. `effort` is applied under the frontmatter effort rules, and `autoCompactWindow` under that field's own rules. Support for `autoCompactWindow` on teammates requires Claude Code v2.1.296 or later, and a split-pane teammate, which has its own pane, ignores the field. Agent teams are experimental and are turned on with `CLAUDE_CODE_EXPERIMENTAL_AGENT_TEAMS=1`.